**What am I supposed to put in place of `o-xxxxxxxxxx` in the EFS template? My own AWS org ID?**

Nothing goes there by your hand, and it is not your ID. The Enterprise Frontier Safeguards (EFS) CloudFormation template published in Anthropic's documentation is a copy for review. It shows each role's full policy for a customer-held Amazon S3 bucket, and its trust policies carry this line:

```yaml
aws:PrincipalOrgID: o-xxxxxxxxxx
```

That value is a placeholder for Anthropic's AWS organization ID, which the roles check on calls to assume them. Because of the placeholder, the published copy must not be deployed. Use it to read the policies, then deploy the file that the Claude Console provides, as it is.